A Claude connector's Configuration tab, reached through Organization settings > Connectors, shows the connector's current state once Managed authorization has been set up. Applied roles lists the roles that connect through managed authorization. Scopes shows what is granted. Managed authorization is how admins on Team and Enterprise plans apply Enterprise-managed auth to a connector.